**Q: An MCP server's metadata came back with three entries in `authorization_servers`. Is that a bug? Who picks?**

It isn't a bug, and your client picks. Under the Model Context Protocol (MCP) specification, version 2026-07-28, an MCP server publishes a Protected Resource Metadata document (RFC 9728) that says where its authorization servers are, and that document is allowed to define more than one of them. Selecting among them is the responsibility of the MCP client, so don't wait for the server to make the choice for you. The guidelines to follow when choosing are in RFC 9728 Section 7.6, titled "Authorization Servers".